# Review notes: workers and tools for a self-hosted Claude Managed Agents server

A developer proposed four behaviors for an application moving to a self-hosted Claude Managed Agents server, where workers are processes that you deploy and that poll an environment for work. The reviewer's comments follow each proposal.

**Proposal 1: The worker uploads a chart and returns it in its tool result with a `url` source.**
Rejected. Workers can't return images or documents by URL, and the server responds to that tool result with a `400` error.

**Proposal 2: A custom tool returns a whole log file as text so that the agent can search it.**
Please change this. Long text in a custom tool result is cut, and no warning is given, so part of the log could go missing unnoticed. Return only the lines that the agent needs. Watch the size of documents and search results too: large ones can end the session, so they have to fit the model's context window.

**Proposal 3: An MCP tool returns a full export, which sometimes exceeds 8 MiB.**
This one fails differently from the custom tool. An MCP tool result above the 8 MiB limit is refused, and the model reads an error instead of the data. Shrink what the tool returns.

**Proposal 4: The agent uses a memory store, with no change to the workers.**
Not ready. With a self-hosted server, syncing memory stores is your workers' job. Prepare them the way you would for memory stores in self-hosted sandboxes.